**I put both `extraKnownMarketplaces` and `additionalMarketplaces` in my Claude Code settings, figuring they'd be combined. Only one set of marketplaces took effect. Also, on another machine my key got renamed?**

The two spellings aren't combined. `additionalMarketplaces` is an alias for `extraKnownMarketplaces`, the setting that registers plugin marketplaces, and it's recognized on Claude Code v2.1.232 or later. If one settings file sets both, Claude Code uses the canonical value and ignores the alias. The same rule covers `strictKnownMarketplaces` and its alias `allowedMarketplaces`. Move all of your marketplaces under a single key.

The rename is expected as well: Claude Code may rewrite `additionalMarketplaces` to `extraKnownMarketplaces` when it updates the file.